Kofi is switching his team's gateway login to access tokens. He wants to list exactly what the login requests from the identity provider, without `offline_access` being added for him.

Two fields of Claude Code's managed `inferenceIdpOidc` setting (v2.1.347 or later), which handles company-account sign-in to an LLM gateway, cover this. `scopes` is one string of scopes separated by spaces. Its default is `openid profile email offline_access`, but it is required when `bearerTokenType` is `"access_token"`, so Kofi has to write it out. The Boolean `appendOfflineAccess` decides whether `offline_access` is added to `scopes` when `bearerTokenType` is `"access_token"`, and it defaults to `true`. He sets it to `false`:

```json
{
  "inferenceIdpOidc": {
    "clientId": "YOUR_CLIENT_ID",
    "issuer": "https://login.microsoftonline.com/YOUR_TENANT_ID/v2.0",
    "bearerTokenType": "access_token",
    "scopes": "openid profile email",
    "appendOfflineAccess": false
  }
}
```